A configuration file that stores one model string per platform needs a special entry for Claude Opus 4.6 on Amazon Bedrock. Copying `claude-opus-4-6` from the Claude API entry would give the wrong form, because the `bedrock-runtime` endpoint, with its InvokeModel and Converse APIs, uses Bedrock-style IDs. The Bedrock form adds a `global.anthropic.` prefix and a `-v1` suffix, producing `global.anthropic.claude-opus-4-6-v1`.